**Storage requirement for Claude connector file transfers**

The storage requirement differs by direction. For uploads, where a tool on the MCP server receives a user's file from Claude, the developer's storage must accept the whole file in one `PUT` or `POST` request. For downloads, where the tool returns a file to Claude, the storage must serve that file to a `GET` request, in byte ranges if it can. File transfers for Claude connectors use an experimental MCP extension.